A fantasy-football assistant greets each manager by team name in the first line of its instructions, followed by thousands of words of fixed scoring rules. Its Python code also lists Claude's tools in a different order from one request to the next. The developer expected the rules to be reused across managers, since only a few characters differ.

Prompt caching in the Claude API is a prefix match: an edit of any size, even one byte, invalidates everything that follows it. A changing first line therefore invalidates the rules behind it. Three design points matter here: where volatile content sits, a frozen system prompt, and a deterministic tool order. The developer should keep `system` identical on every call, move the team name into the user message, and send tools in a fixed order. If `response.usage.cache_read_input_tokens` stays at zero across repeated identical-prefix requests, something is still silently changing the prefix.